**I'm new to device-code grants. While the user is still approving in the browser, what should my bootstrap server tell Claude Desktop, and what happens afterward?**

In device-code mode, where your bootstrap server is also the authorization server, Claude Desktop polls your `token_endpoint`. Each poll carries `grant_type=urn:ietf:params:oauth:grant-type:device_code` and the `device_code` you issued earlier. As long as approval is outstanding, respond with:

```json
{"error":"authorization_pending"}
```

After the user approves, return the token and its lifetime:

```json
{ "access_token": "eyJhbGciOiJSUzI1NiIs...", "expires_in": 3600 }
```

The last piece is the configuration endpoint. When `GET <bootstrapUrl>` arrives with a valid bearer token, identify the user from the token's claims and send back that user's configuration.